**Catch the 400, or watch what gets through**

Teams shipping on Claude API models with preserved thinking, such as `claude-haiku-5-5`, have two ways to track thinking blocks invalidated by history changes. In the first, each "bound to a different conversation" 400 error is written to a log and handled by code that lets the conversation carry on. In the second, the team inspects production traffic for failing thinking that reached Claude. That second kind of monitoring applies when requests give no value for the beta setting `thinking.block_binding.prefix_mismatch_behavior`.